**Managing skills over the API from TypeScript**

Two URLs cover the basic handling of skills. On /v1/skills, POST makes a new `Skill` and GET produces a `SkillsPageCursor`. On /v1/skills/{skill_id}, GET fetches one `Skill` and DELETE removes it, answering with a `DeletedSkill`. Anthropic's TypeScript SDK maps these four requests, in that order, to `create`, `list`, `retrieve` and `delete` on `client.skills`.

```ts
client.skills.create({ ...params })            // POST /v1/skills
client.skills.list({ ...params })              // GET /v1/skills
client.skills.retrieve(skillID, { ...params }) // GET /v1/skills/{skill_id}
client.skills.delete(skillID, { ...params })   // DELETE /v1/skills/{skill_id}
```